**Typefully integration for Claude: draft, queue, media, and tag tools**

The Typefully integration for Claude, a social media scheduler on Claude's marketplace, lists 24 tools. Ten of them fall into these groups:

- Drafts: `create_draft`, `edit_draft`, `get_draft`, `list_drafts`, `delete_draft`
- Queue: `get_queue`, `get_queue_schedule`
- Media: `create_media_upload`, `get_media_status`
- Tags: `create_tag`

Drafts form the largest of these four groups with five tools, while the queue and media groups have two each.